**Q: Is there a Claude plugin that can look at my Shopify store and tell me why people aren't buying?**

Yes. Shopify Sales & CRO Skills - Automations.app is a plugin listed in the Claude marketplace, and its main job is to audit a Shopify store from its URL. You give it the store address, and it looks for the places where shoppers drop off before completing a purchase. It also points out what to fix first, so the audit comes back with a priority and not just a list of problems. The "CRO" in the plugin's name stands for conversion rate optimization, the practice of raising the share of visitors who go on to buy.